**How to steer a Managed Agents session from the keyboard**

These steps cover the terminal view of `ant beta:sessions connect`, the ant CLI command that attaches to a Claude Managed Agents session.

1. **Connect with detail visible.** Detail means tool inputs and results, token usage, and status events. The `--verbose` flag (short form `-v`) shows it from the start:

   ```bash
   ant beta:sessions connect sesn_011CZkZAtmR3yMPDzynEDxu7 --verbose
   ```

   Ctrl+O shows or hides the same detail at any point.

2. **Read back through the transcript.** Page Up and Page Down scroll. As soon as you scroll up, the view stops following new output, and pressing End resumes following.

3. **Write to the agent.** Type your input and press Enter, which sends it as a `user.message` event. For a message of several lines, use Alt+Enter or Ctrl+J to begin each new line, since Enter alone sends.

4. **Stop the agent mid-task.** Esc, pressed while the agent is running, interrupts it with a `user.interrupt` event.

5. **Answer an approval request.** If a tool call is waiting for you, the input line reads **Allow tool call?** Pick **Yes**, **No**, or **No, and tell the agent why**. Your answer goes out as a `user.tool_confirmation` event, and a reason you type travels in its `deny_message`.

6. **Walk away.** Ctrl+C detaches, and so does Ctrl+D on an empty input line. Detaching differs from interrupting: Esc interrupts the running agent, while Ctrl+C leaves the session running. Reconnecting later brings back the whole history.